**Honest question: adding streaming or caching can't alter what Claude answers, so why would I need an eval to call it an improvement?**

Because no latency change to a Claude API application is safe for answer quality unchecked, and that includes caching, streaming and limits. Every workload differs. A change counts as a win only when the project's eval shows quality held and a measurement shows the wait fell on your workload.

You can still time changes without an eval, but those timings show directions only. Mark them "quality not checked" and keep that label on the diff, the report and any commit message:

```
Add prompt caching (quality not checked)
```

Shipping an unchecked change remains your decision. If you do, begin with the options least likely to change the answers.